"Building with Advanced Agent Capabilities for Claude on Vertex AI", an on-demand workshop among Anthropic's webinars, covers three capabilities for advanced AI agents. The first is multi-layered memory architectures, which persist and learn across sessions. The second is advanced reasoning patterns, which enable multi-step planning and self-correction. The third is custom tool integrations for Claude on Vertex AI.